**`schema_enforcement_failed` responses are billable**

`schema_enforcement_failed` marks a Claude API structured outputs response that didn't match the requested schema, on models later than Claude 5.5. Outside the platforms and features where the result differs, such as Amazon Bedrock, it isn't an error, and you're billed for the response. The charge doesn't depend on getting something usable. The `content` field can be empty, and the JSON can stop partway or be absent.